**Our playbooks and account docs are scattered across a few tools. Where can Anthropic's sales plugin pull documents from?**

Those tools fall under the category the plugin calls docs and knowledge base, written `~~knowledge base` in the placeholder naming shared across Anthropic's knowledge-work-plugins repository. The sales plugin includes four servers in that category: Google Drive, Notion, Atlassian (Confluence) and Microsoft 365 (SharePoint). SharePoint comes through the Microsoft 365 connector, which needs setup at the organization level, meaning an admin enables it in Claude before people can sign in. Box, Dropbox and Guru are listed as other options. Since the skills refer to the category rather than to one product, any connector in it works.